A computer science student is adding video meetings to his capstone project. He has changed his server settings after seeing "SharedArrayBuffer is not defined", and he wants a quick way to tell whether the change worked.

One value in the browser answers that. The debug checklist in "Web: SharedArrayBuffer and Gallery View", a Zoom Meeting SDK Web reference in the partner-built Zoom plugin for Claude (anthropics/knowledge-work-plugins), says to look at this in the DevTools console:

```js
window.crossOriginIsolated
```

The value should be `true` for features that depend on SharedArrayBuffer, which the checklist abbreviates as SAB. It shows whether the page has cross-origin isolation, and the reference names missing isolation as the cause of many gallery view and performance issues.

If the value is not `true`, the checklist has a second item for him: verify that the required headers are present on all relevant responses, meaning HTML, JS and WASM.